**The `error` event in a Claude API stream**

An `error` event in a stream arrives after a 200 response, according to the shared rules of the Claude SDKs. It therefore never gets the error class for an HTTP status or for an error code. Those failures are told apart by the `error.type` in the event. The rule is stated in the CLAUDE.md file of Anthropic's anthropic-sdk-rust repository.